The Admin keys page in the Claude Console (`platform.claude.com/keys/admin-keys`) lists Console Admin API keys and is where you delete them. These keys have no selectable scopes. The other key type for the Claude Compliance API, the Compliance Access Key, is handled in claude.ai instead. Open **API** under **Organization settings** and find the **Keys** section, where you can delete the key or read its scopes in the **Scopes** column.